Honey harvest is approaching, and the developer of a beekeeping-supply shop's product-advice chat wants more tokens per minute. On the **Rate limits** page of the Claude Console, where he expected a **Request higher limits** button, he finds **Contact sales** and no explanation.

On Claude Platform on AWS, which Anthropic operates and AWS IAM controls access to, that swap has two causes worth checking. The first is a missing permission: the IAM principal he signed in with needs `aws-external-anthropic:ListAccountRateLimitIncreaseRequests` to see the button, and lacking it produces no error message at all. The second concerns the organization itself. If it has HIPAA readiness enabled, a Zero Data Retention (ZDR) arrangement, or customer-managed encryption keys (CMEK) turned on, it can't use the form, and adding IAM actions won't change that. Granting the action fixes only the first cause.